To keep vault credentials in HashiCorp Vault, a self-hosted Claude Managed Agents server with `secret_store.type: hashicorp_vault` must know Vault's `https://` URL, which goes in `secret_store.address` (`CMA_SECRET_STORE__ADDRESS`). If your KV version 2 engine isn't at `secret`, give its path in `secret_store.mount`. Where a Vault Enterprise namespace contains the mount and login method, name it in `secret_store.namespace`. The CA that signed Vault's certificate can be supplied as a PEM file through `secret_store.ca_cert_file`.

```yaml
secret_store:
  type: hashicorp_vault
  prefix: cma/
  address: https://vault.example.com
  mount: kv
  ca_cert_file: /etc/cma/vault-ca.pem
  token_file: /run/vault/token
```